Earnings PDFs full of tables are hard for traditional PDF parsers, so a page can instead be rendered to PNG, encoded as base64 text, and shown to Claude as a picture. In Python, the encoded string goes into the `data` field of a `source` dictionary that declares its encoding and media type:

```python
block = {"type": "image", "source": {"type": "base64", "media_type": "image/png", "data": base64_encoded_png}}
```

This shape is a Claude API image content block. "Using Haiku as a sub-agent", the Claude Cookbook recipe published March 13, 2024, uses it for every page it sends to Claude Haiku 5.5.